Clicks land correctly on the office monitor but overshoot on the developer's sharp-screened laptop. The product is a video-editing macro tool that captures the screen, asks Claude where the export control is, and presses it. The rescaling from Claude's resized image back to the screenshot has been checked and is correct.

The missing step concerns HiDPI displays, where screenshot pixels differ from the screen's logical coordinates. Coordinates derived from Claude's output must additionally be divided by the display scale factor before acting on such a screen. In Python:

```python
rel_x, rel_y = x / resized_w, y / resized_h
click_x = rel_x * screenshot_width / scale_factor
click_y = rel_y * screenshot_height / scale_factor
```

Here `resized_w` and `resized_h` are the dimensions of the image Claude processed, and `scale_factor` is the display's scale factor. The division comes on top of the resize correction and does not replace it.